Before estimating an update, the lead of a genealogy-research agent lists how the installation departs from stock: it uses an in-house sandbox image with extra document tools, and schema changes run under a separate database login.

Certain customizations add steps to an upgrade of self-hosted Claude Managed Agents, grouped in the upgrade procedure under "Customized deployments". Which ones count depends on the platform.

On Kubernetes, the extra steps apply to deployments that use any of these:

- the egress gateway
- their own sandbox image
- the Files API
- a separate database role for migrations

On Docker Compose, they apply to deployments that use agent identity or a separate database role for migrations.

This team runs on Kubernetes and matches two items, so it follows those steps while preparing the new release, ahead of the maintenance window.